The customer-inquiry-intake skill, one of the skills in the Claude for Manufacturing plugin, counts a phone photo of a marked-up print among the five formats in which a request for quotation (RFQ) can arrive. For this format it directs Claude to do two things: extract what is visible in the photo, and mark the resulting line for human review.